# Annotated line: `deletion_protection` across the life of a Claude Tag channel

The resource `anthropic_beta_claude_tag_slack_channel` in Anthropic's Terraform provider sets up, configures and removes a Slack channel in Claude Tag. The underlying Claude Tag API is a beta that only Claude Enterprise organizations can use. One argument guards removal, and its value changes at known points.

**At creation or import.** Protection is on without being written, and an imported channel gets the same default.

**In normal operation.**

```hcl
deletion_protection = true
```

Three actions would destroy the resource: running `terraform destroy`, deleting the resource block, and changing `slack`. With the value at `true`, each fails at the plan stage.

**Ahead of a move to another Slack channel.**

```hcl
deletion_protection = false
```

This line gets an apply of its own, joined by `enabled = false` if Claude is on in the old channel. A single apply can't disable protection and also remove the channel, since the provider consults state for the argument and disregards the configuration.

This is also the last point at which to collect what the move leaves behind. The new channel won't receive the old one's sessions or memory. Terraform also doesn't show some configuration, the plugin list for example, so open the channel in claude.ai to check it. Export any transcripts you must keep, noting that they name the channel by agent ID.

**During the move.** The second apply writes the new channel's IDs into `slack`, which removes the old channel permanently.

**After the move.** The third apply sets `deletion_protection = true` again, together with the `enabled` value that the new channel needs.